**Q: My memory store has both `/notes/todo.md` and `/notes-archive/todo.md`. If I filter `anthropic_beta_memories` on `/notes/`, I assume the archive one stays out. Correct?**

Correct. In the Anthropic Terraform provider, the `path_prefix` argument of `anthropic_beta_memories` matches whole path segments, so `/notes/` matches `/notes/todo.md` and does not match `/notes-archive/todo.md`. Only memories whose path starts with the prefix are returned. The prefix must end with `/`.

```hcl
data "anthropic_beta_memories" "notes" {
  memory_store_id = "memstore_..."
  path_prefix     = "/notes/"
}
```

To list the whole store instead, omit `path_prefix` entirely.